**Effect of `disable-model-invocation: true`**

Setting `disable-model-invocation: true` in the frontmatter of a Claude Code slash command narrows how it can be started. The command is then invokable only by a user typing `/command`, and it is not available to the SlashCommand tool, which is the route for programmatic invocation. The frontmatter reference in the plugin-dev plugin calls this arrangement "Safer for sensitive operations".

```yaml
---
description: Delete all test data
disable-model-invocation: true
---
```